"New chat" in the quick entry text box of Claude Desktop on Mac shows the user's five most recent conversations when clicked. Quick entry is the feature that opens Claude from any app on macOS 12 or later, and its text box appears after a double-tap of the Option key, the default shortcut once it is enabled.